Per-turn reminders in a tool loop are the main use of turn-scoped system messages, a Claude Messages API beta (header `mid-conversation-system-clear-at-2026-08-21`) whose text reaches the model only until a later user message appears. Whenever the reminder should be seen, append a new copy after the `user` message that carries the `tool_result` blocks. Claude Sonnet 5.5 might ignore a reminder placed after every tool result, so send it less often on that model.

```json
{
  "role": "system",
  "clear_at": "next_user_message",
  "content": "Request independent reads in one turn."
}
```